An access token from `gcloud auth application-default print-access-token` is the credential for registering an OpenTelemetry collector from a Google Cloud project. The token goes in the `Authorization` header, next to `anthropic-version: 2026-10-21`, and the path runs through `locations/global/claudeOrganization/invoke` before the usual `/v1/organizations/telemetry_destinations`.

```bash
curl https://claude.googleapis.com/v1/projects/$ANTHROPIC_GOOGLE_CLOUD_PROJECT/locations/global/claudeOrganization/invoke/v1/organizations/telemetry_destinations \
    -H "Authorization: Bearer $(gcloud auth application-default print-access-token)" \
    -H 'Content-Type: application/json' \
    -H 'anthropic-version: 2026-10-21' \
    -d '{"endpoint_url": "https://gateway.example.com", "workspaces": {"type": "all"}}'
```

This POST creates a Claude telemetry destination (beta) on Google Cloud, Anthropic managed.